**Q: Why is there no "% funded" column in my alts brief? It seems like simple division.**

The `/alts-brief` skill in Anthropic's Claude for Financial Advisors plugin leaves that calculation out on purpose. It reports commitment, called and unfunded amounts as three separate figures, and it tells Claude neither to derive a "% funded" from them nor to reconcile them against each other. The skill's reason is that the three are reported independently, are not meant to tie, and dividing them can produce a figure over 100%. A paid-in percentage appears only when a platform reports one itself, and the brief cites that platform. A related rule covers a position with two different value figures: the brief shows one and says which it is.